# Worked example: uploading a 2 MB plugin with scanning on

Priya uses Claude Desktop on third-party (3P), version 20.12914.0. Her administrator has turned on skill scanning, which has also covered uploaded plugins since 20.10192.0, and the model list includes `claude-opus-5-5`, a model that allows larger skills. Her plugin has 2 MB of text, and its largest file is 600 KB.

**Total text.** The cap for her version is 3.2 MB, so 2 MB fits. From 20.10192.0 up to 20.12914.0, the cap was 1 MB, or 400 KB with no model that allows larger skills, and the plugin would have been refused.

**Largest file.** The app refuses a text file of about 1 MB or more, so 600 KB fits. Without a model that allows larger skills, the threshold is about 400 KB and this file would be too large.

**Contents.** Her first upload includes a `.git` folder, and the app won't save it. It would equally refuse a `.zip` file inside the upload, a file of an unknown kind that isn't UTF-8 text, or a file that the scan doesn't read when `plugin.json` names it as something Claude Code loads, such as hooks. She removes the folder and uploads again.

**The scan.** Her version scans a longer plugin in parts, with one request or more per part. A single scan of 1 MB can take several hundred thousand input tokens, and each later save starts another scan.

**The record.** With `otlpEndpoint` set and `otlpDesktopLogLevel` not `off`, the organization's OpenTelemetry collector receives a log record with the body `custom3p_plugin_scan_completed`. A skill's record would read `custom3p_skill_scan_completed`.